**One verb, three resources: `update` in the Admin API**

Three quite different administrative jobs share a method name in the Admin API's Python SDK. Each call lives under `client.beta.organization`, takes a prefixed resource ID as its first argument, and names what should change in keyword arguments.

| Job | First argument | Keyword arguments |
| --- | --- | --- |
| Change a member's role | `user_...` | `role` |
| Deactivate or rename an API key | `apikey_...` | `status`, `name` |
| Attach an encryption key to a workspace | `wrkspc_...` | `external_key_id` |

**Members.** `users.update("user_...", role="developer")` applies to a person who already belongs to the organization. Someone who doesn't yet belong is invited with `invites.create(email="user@example.com", role="developer")`, and a member who should go is handled by `users.remove("user_...")`.

**API keys.** Turning a key off is an update, done with `status="inactive"`. A `name` argument relabels the key, and a single request can carry both:

```python
client.beta.organization.api_keys.update("apikey_...", status="inactive", name="New Key Name")
```

**Workspaces.** A customer-managed encryption key (CMEK), called an external key in the API, is attached by updating the workspace. This update is the last of three steps. The key is first registered with `external_keys.create`, whose result is `key` below, and then validated:

```python
client.beta.organization.external_keys.validate(key.id)
client.beta.organization.workspaces.update("wrkspc_...", external_key_id=key.id)
```

Claude Platform on AWS departs from this sequence: its client is different and validation is not a step there.

When one script holds all three updates, the prefixes offer a quick check that each ID went to the right method.